**Q: Coming from Postgres, I assume the way to speed up a big Snowflake table is to add indexes. Correct?**

Not according to the sql-queries skill in Anthropic's knowledge-work-plugins Data Analyst plugin, which advises clustering keys rather than traditional indexes on large Snowflake tables. It pairs that with filtering on the clustering key columns so that partition pruning takes place. Three more tips round out the skill's Snowflake list. Set the warehouse size to suit the complexity of the query. Use transient tables for staging or temporary data. To avoid running an expensive query a second time, use this expression:

```sql
RESULT_SCAN(LAST_QUERY_ID())
```